**Q: As an admin, I deny `Bash` through managed settings. Will that also stop shell commands in Cowork in the Claude Desktop app, given that Cowork has its own shell tool?**

Yes. Cowork sessions run shell commands through `mcp__workspace__bash` and provide `mcp__workspace__web_fetch` for web fetches, and Claude Code applies deny rules that name the whole `Bash` or `WebFetch` tool to those Cowork tools. A managed rule like this one stops Claude from running shell commands in Cowork:

```json
{
  "permissions": {
    "deny": ["Bash"]
  }
}
```

The block message names the Cowork tool: `Permission to use mcp__workspace__bash has been denied.`

Allow rules don't carry over in the same way. Claude Code never applies a `Bash` allow rule to `mcp__workspace__bash`.